Sometimes a command in Claude Code's Bash sandbox needs to read a path inside an area that a `sandbox.filesystem.denyRead` rule blocks, or one that is hidden by default. Listing the path in `sandbox.filesystem.allowRead` opens it again, and user, project, local and managed settings files can all hold that key. An organization that wants only its own deployed entries to count can set `sandbox.filesystem.allowManagedReadPathsOnly`. This key belongs only in managed settings, and with it Claude Code honors `allowRead` entries from managed settings alone.